Pre-defined parallelization means fixing the subtasks ahead of time, so the same variations are generated regardless of context. The Claude Cookbook recipe of December 19, 2024 recommends it over the orchestrator-workers pattern whenever a task's subtasks are always the same. Orchestrator-workers has an orchestrator LLM decide at runtime what the worker LLMs should do, and that ability suits complex tasks whose subtasks can't be predicted in advance. Predictable subtasks are better served by the simpler approach.